On the same terminal where she tests API calls through a staging proxy, a developer of a music-licensing search agent is about to bring up a new version of the containerized agent server. Her shell still exports the proxy's address and a test key.

Those variables would leak into the deployment. During a Docker Compose upgrade of self-hosted Claude Managed Agents, Compose passes the values of three environment variables to the server, and the server uses them for its model calls. The agent's traffic would then follow her test settings.

She clears them in the terminal where the Compose commands will run, before running any:

```bash
unset ANTHROPIC_BASE_URL ANTHROPIC_API_KEY ANTHROPIC_AUTH_TOKEN
```

The command covers the base URL, the API key and the auth token together.